`environment_id` is the argument that names the environment when a Claude Managed Agents (beta) session is created, and it is passed together with an agent reference. An environment defines the networking and runtimes the agent needs. This Python example makes a cloud environment whose networking is limited but allows package managers:

```python
environment = client.beta.environments.create(
    name="weather-env",
    config={
        "type": "cloud",
        "networking": {"type": "limited", "allow_package_managers": True},
    },
)
session = client.beta.sessions.create(
    agent={"type": "agent", "id": agent.id, "version": agent.version},
    environment_id=environment.id,
)
```